**If we set up Harvey's agents for due diligence, do they make the legal calls too? I've been doing M&A work a long time and I'm wary of that.**

Not as Harvey describes it. Its Claude Marketplace listing divides the work this way: "Your team handles the judgment calls; Harvey handles the rest." The workflow automation feature of Harvey, a legal AI platform powered by Claude, lets you set up agents to carry out multi-step tasks, and the listing names three examples: due diligence reports, disclosure reviews, and regulatory filings. By that account, the agents do the steps involved in producing something like a due diligence report, while decisions that need legal judgment remain with your lawyers.